Nadia joined a product design team last week and needs to learn why a checkout redesign was shelved. The answer could be in an old Slack discussion, in a shared planning document, or in one of the tools the team uses. She does not know which, and her colleagues only half remember.

If her team uses Claude Tag, she can ask in the channel. Claude Tag adds Claude to a channel in a team workspace like Slack, on Team and Enterprise accounts. It can sift through everything the team has given it access to: chat history, shared documents, and even the team's connectors and tools. Nadia tags Claude and asks what happened to the redesign. The access is the condition, so the team should give Claude Tag access to the places where such decisions are recorded.